**Why the downtime record copies the export's shape**

The claude-for-manufacturing plugin, kept in the GitHub repository anthropics/claude-plugins-official, links its skills into chains, and a handoff contract defines what one skill passes to the next. The file `downtime-record.md`, at contract version 3, covers Chain 4, "breakdown to next report". The `breakdown-diagnosis` skill emits the record, and the `daily-production-report` skill consumes it into its downtime log and its exceptions.

Chain 4's build note sets two conditions. The first is that `breakdown-diagnosis` must emit a downtime record "in exactly the shape `daily-production-report` consumes, with no transformation step in between". The second is that the schema is to be defined before either skill is built.

The reason lies in what the report already does. `daily-production-report` reads downtime events from the plant's MES (manufacturing execution system) or historian export. When a diagnosis produces a record, that record joins the same log as one more row and does not arrive as a separate feed. Two differing shapes would force the report to reconcile them, and the contract warns that a reconciliation step between two sources of downtime is precisely how a stoppage gets counted twice or dropped.

From this follows the layout of the record. It takes the shape of the MES downtime export and adds diagnosis fields, and the contract says that it is deliberately not a richer object. The fields fall into two groups. Those describing the stoppage itself are identical to an export row. Those describing the diagnosis are additive only.